A documentary researcher keeps drafting questions like "Did you enjoy the mission?", which a subject can close with one word. He wants questions that draw out stories. The Claude Cookbook Deepgram notebook, published April 10, 2024, addresses this in its system prompt, the task instructions passed in the `system` parameter of `client.messages.create` in the Anthropic Python SDK. After asking `claude-opus-5-5` for thoughtful, open-ended interview questions based on the given context, the prompt names what to leave out and what to aim for:

```text
Avoid yes/no questions or those with obvious answers. Instead, focus on questions that encourage reflection, self-assessment, and the sharing of specific examples or anecdotes.
```

To use it, he transcribes his earlier recording with Deepgram, sends the transcript as the user message, and keeps these two sentences at the end of the `system` string, as the notebook does.